**Set Up Slack Channel can also set up a workspace**

Set Up Slack Channel is the only Claude Tag API endpoint that sets up a Slack workspace, meaning that it causes Claude Tag to hold a settings record for it. This applies to a workspace that your organization owns but that isn't set up yet: the first such request for a channel in it sets up the workspace too. Claude's first use in the workspace has the same effect. No endpoint in this beta API, available only to Claude Enterprise organizations, removes a workspace.